Gradual drift from memory poisoning and slow-acting supply chain attacks are subtle enough to slip past rule-based detection. Monitoring an AI agent's behavior continuously can catch them. To put that into practice, Anthropic's guide "Zero Trust for AI Agents" advises teams to define how much variance in behavior is acceptable, expressed as variance thresholds, and to flag deviations so that they are reviewed.